Developers' prompts, along with what signs each request, go to whoever operates the address that Claude Code sends model requests to. For developers signed in to an organization through the Enterprise Admin Console, an admin may already have set that address while configuring Claude Desktop. The value sits on the **Connection** page, in **Bedrock base URL** or in the matching field for another cloud provider, and Claude Code uses it whenever it is filled in.